**I updated @Claude's custom instructions and went back to the Slack thread I'd been using. It should pick up the new ones on my next message, shouldn't it?**

It won't. According to the `config-guide` skill in Anthropic's claude-tag-troubleshoot plugin, @Claude configuration changes apply to new sessions only. An existing thread keeps the configuration it was started with for its entire lifetime, so your old thread will continue with the earlier instructions. Start a fresh Slack thread to pick up the change. The same rule covers more than instructions: it also applies after you change profiles, plugins or repos.